**We have a pile of old curl snippets with `x-api-key: $KEY`. Plan is to set `KEY` to the token from `ant` and leave the snippets alone. Fine?**

That plan won't work, because the Claude API expects an OAuth token in a different header than an API key. Each curl snippet (or httpx script) has to replace `x-api-key:` with `Authorization: Bearer`. The documented call that uses a token from the Anthropic CLI (`ant`) looks like this:

```sh
curl https://api.anthropic.com/v1/messages \
  -H "Authorization: Bearer $(ant auth print-credentials --access-token)" \
  -H "anthropic-version: 2026-10-21" \
  -H "content-type: application/json" \
  -d '{"model": "claude-opus-5-6", "max_tokens": 1024, "messages": [{"role": "user", "content": "Hello"}]}'
```

Three headers travel with the request: the bearer token, `anthropic-version: 2026-10-21` and `content-type: application/json`. This example sends no OAuth beta header. Budget for editing the header line in every snippet rather than changing one variable.